In a chat, the user directs every step, which means the AI saves time only while the user is present. Scientists who want to delegate an entire workflow instead can learn how in the Claude Academy beta course AI Fluency for Scientists. The relevant section, which ends with a tested skill and a weekly reporting agent, is titled "Learn to work agentically".